**Code review: a hardcoded Claude API key in a Python script**

The pull request adds this line and notes that the script will run on a third-party CI/CD platform and later on a cloud host:

```python
my_api_key = "your-api-key-here"
```

**Comment 1: take the key out of the code.** Read the Claude API key from an environment variable instead. For local runs, install the helper with `pip install python-dotenv`, create a `.env` file in the project directory holding `ANTHROPIC_API_KEY=your-api-key-here`, and replace the line with:

```python
from dotenv import load_dotenv
import os

load_dotenv()
my_api_key = os.getenv("ANTHROPIC_API_KEY")
```

**Comment 2: ignore the `.env` file.** This repository uses git, so `.env` must be listed in `.gitignore`. Without that entry, the file and the key inside it could be distributed publicly by accident.

**Comment 3: the CI/CD platform.** Uploading the key there gives the platform's developer access to our Claude Console account. The same is true of a web-based IDE or a cloud provider. Please confirm that we trust this vendor's reputation; if we don't, it shouldn't get the key. If we do, register the key as an encrypted secret. Moving it into the pipeline's configuration file is not a fix, because a key should never appear directly in code or configuration files.

**Comment 4: the cloud deployment.** Don't ship the `.env` file to the cloud host. Encrypted secret storage is preferred over dotenv files in cloud environments, and the provider's secret management solution can hand the key to the application as an environment variable.